# Worked example: a Ruby MCP client talking to a Python server

A developer has a Model Context Protocol (MCP) server written in Python and wants Claude to use its tools from a Ruby program. The Ruby client of the MCP "Build an MCP client" tutorial (docs version 2026-07-28) handles this pairing directly:

```bash
bundle exec ruby client.rb path/to/server.py
```

Passing `path/to/server.rb` or `path/to/build/index.js` instead would start a Ruby or Node server.

**Connecting.** `File.extname` returns `.py`, so the client selects the `python3` command; `.rb` selects `ruby` and `.js` selects `node`. The client then connects over stdio and prints the tool names it finds:

```ruby
@transport = MCP::Client::Stdio.new(command: command, args: [server_script_path])
@mcp_client = MCP::Client.new(transport: @transport)
@mcp_client.connect
```

At this point `@anthropic_client` is still nil, as it was when the object was constructed.

**The first query.** Each MCP tool is described to Claude by its `name`, `description` and `input_schema`, the Anthropic tool format. The first API call triggers `@anthropic_client ||= Anthropic::Client.new(api_key: ENV["ANTHROPIC_API_KEY"])`, using the key that `dotenv` loaded from `.env`.

**Handling the reply.** Suppose `claude-haiku-5-5` answers with a sentence and one tool request. The client matches the sentence as an `Anthropic::Models::TextBlock` and the request as an `Anthropic::Models::ToolUseBlock`, then runs the tool on the Python server:

```ruby
result = @mcp_client.call_tool(name: tool_use.name, arguments: tool_use.input)
is_error = result.dig("result", "isError") == true
tool_result_content = result.dig("result", "content")
```

Both values are nested under the `"result"` key. The text items of the content and the error flag go back to Claude in a `tool_result` block, and the reply to that follow-up request is examined in the same way.